**I've been running `/sandbox` in every repo I open. Can Claude Code just have Bash sandboxing on everywhere?**

Yes. The `/sandbox` command only covers one project, but your user settings file can turn sandboxing on across projects. Add this to `~/.claude/settings.json`:

```json
{
  "sandbox": {
    "enabled": true
  }
}
```

If you'd rather not edit the JSON by hand, ask Claude to make the edit for you.

Bash sandboxing limits where Claude's shell commands can write and which websites and servers they can connect to, though it isn't a security boundary. It needs nothing installed on macOS. Linux and WSL2 need bubblewrap and socat, and on Windows you run Claude Code inside WSL2. If you use auto mode, restart Claude Code after turning sandboxing on.